**Q: I'm planning a Zoom bot that joins meetings, and I'd also like it to schedule some and fetch Zoom's recordings afterward. Does one skill in the Zoom Claude plugin handle everything?**

It takes a chain of three. The `meeting-sdk/linux` skill in the Zoom plugin (anthropics/knowledge-work-plugins) defines itself as primary and covers the visible participant, the join flow and raw recording control. It then says to add `zoom-rest-api` when the bot has to fetch OBF or ZAK tokens (the tokens used for external meetings), schedule meetings or turn on account-side cloud-recording settings. `zoom-webhooks` joins the chain when Zoom cloud recordings have to be retrieved once the meeting has ended. For your plan, scheduling brings in `zoom-rest-api` and post-meeting retrieval brings in `zoom-webhooks`, with Meeting SDK Linux handling the join.